Ten JSON fields make up the body when an app that authenticates with a client assertion pushes its authorization values in the Sign in with Claude beta. Two have set values: `response_type` is `"code"` and `code_challenge_method` is `"S256"`. The app supplies `client_id`, `redirect_uri`, `scope` (such as `"openid email"`), `state`, `nonce` and `code_challenge`. The last pair, `client_assertion_type` and `client_assertion`, authenticates the app with a short-lived JWT. Send them from the back end with this request, known as a pushed authorization request:

```
POST https://auth.claude.com/v1/oauth/par
```